Claude Code was adopted by 80% of the developers at Matillion, the Europe-based data integration company. According to Anthropic's Matillion case study, those developers reported an average 41% reduction in the time they spent on pull requests. The 41% figure is self-reported: it comes from Matillion's internal surveys of its developers.